**Timeline: how Airtree came to adopt Claude Cowork**

Airtree is a venture capital firm that backs founders in Australia and New Zealand. Partner Jackie Vullinghs gave Anthropic this account of the firm's path to Claude Cowork.

**The starting problem.** Airtree had the information it needed, but that information sat in many places: Google Workspace, Slack, Notion, Affinity, Sigma, Webflow, Typeform and Canva. Vullinghs called this scattering the firm's biggest operational pain point. Ad-hoc dashboards, new Slack channels and consolidated reporting were all tried, yet pulling data and synthesizing insights across platforms remained slow and fragmented.

**A year of exploration.** The firm spent a year looking at various AI and automation tools. Seats and subscriptions quickly add up, Vullinghs said, above all when a tool serves one step of a workflow instead of the whole workflow end to end.

**The winter break.** A few employees got hooked on Claude Code. They built Skills to automate routine tasks and saw dramatic improvements in productivity. Bringing the whole team onto the terminal felt hard, however.

**January.** Claude Cowork came out, and many on the team were quick to try it. Its accessible UI removed the technical barrier of the terminal and made onboarding easy. Airtree had not wanted to retrofit its work around a new tool, and Vullinghs said that Cowork meets the team where it already is, in Google Docs, Granola and Slack.

**The course.** Airtree's Data Lead built a one-hour course tailored to the firm's different functions. It opened with the basics, moved on to connecting tools the team already used, and built up to creating Skills. Vullinghs summed up the reaction as "this is going to change how I work" rather than "this seems useful."